Every few milliseconds, a boat rental site's backend logs a JSON parse error. It lets Claude call a tool with a marina location and tries to decode each streamed piece as it comes in.

Those pieces aren't complete JSON. When the Claude Messages API streams a `tool_use` block, the block's `input` field arrives in deltas of type `input_json_delta`, which carry partial JSON strings for maximum granularity:

```sse
event: content_block_delta
data: {"type": "content_block_delta","index": 1,"delta": {"type": "input_json_delta","partial_json": "{\"location\": \"San Fra"}}}
```

The backend should join the `partial_json` strings for that `index` and parse the result once `content_block_stop` arrives. The final `tool_use.input` is always an object, never a string. A `tool_use` block can also stay open with no `content_block_stop`, so the tool should run only when the stop reason is `tool_use`.